**Q: I'm new to this. Before I try compaction or clearing on my Claude agent, how do I know what I'm even improving on?**

Run the agent once with no context-management configuration and treat that as your baseline. The Claude Cookbook context engineering notebook (March 20, 2026) starts this way, before applying compaction (summarizing the context), tool-result clearing (dropping old tool outputs) or memory (external notes). In Python it calls its own agent-loop helper, `run_research_session`, leaving the `context_management` argument unset:

```python
baseline = run_research_session(RESEARCH_TASK, label="baseline", max_turns=12)
```

`RESEARCH_TASK` is the notebook's initial prompt. The notebook then views this one run under two lenses: what happens on a 1M-token window, which Claude Sonnet 4.6 and Claude Opus 4.6 provide, and what would happen on a 200K window, where earlier models stop.